**`verify_prompt_for` sets the verifier against the result**

`verify_prompt_for` writes the instructions for second-wave subagents in Anthropic's Python orchestration mode example for the Claude API (`claude-opus-5-6`). Its fixed opening, placed ahead of the subtask and the result, is deliberately skeptical:

```python
"Adversarially verify the subagent result below: try to REFUTE it. Re-derive the "
"claims yourself with bash rather than trusting the result, and look for evidence "
"that contradicts them. Default to refuted if uncertain. Call report_findings with "
"summary 'refuted: <why>' or 'confirmed: <why>', citing the file:line or command "
"output that decided it.\n\n"
```

`report_findings` is the tool subagents use to finish. The bash commands a verifier runs execute locally with no sandbox.